**If I put a prompt in a Claude Desktop SSH link, Claude starts working on it as soon as someone clicks, right?**

No. The optional `q` parameter holds URL-encoded text for the prompt box, and Claude Desktop fills that text in without sending it. The user decides whether to send.

```text
claude://code/new?ssh_host=build.example.com&q=Investigate%20the%20failed%20deploy
```

One side effect deserves a warning to your users: the prefilled prompt takes the place of any text the user has typed but not yet sent. Desktop limits links this way because anyone can write a `claude://code/new` link, and for the same reason it asks the user to confirm before selecting the SSH connection. SSH links require Claude Desktop v2.110.0 or later.